The `messages` argument of `messages.create` in the Anthropic SDK for Ruby takes an array of hashes. Each hash has a `role` key, such as `"user"`, and a `content` key holding what is said. In this call to the Claude API, the array contains a single user message:

```ruby
anthropic = Anthropic::Client.new

message = anthropic.messages.create(
  max_tokens: 1024,
  messages: [{role: "user", content: "Hello, Claude"}],
  model: Anthropic::Model::CLAUDE_OPUS_5_6
)
```